**New spans appeared in our traces after upgrading the Anthropic Go SDK**

*Hi all! I bumped anthropic-sdk-go past 1.81 and now our tracing backend shows spans I never wrote any code for. I assumed I'd have to instrument the client myself. Where are these coming from?*

The SDK is producing them. Native OpenTelemetry tracing arrived in version 1.81.0 of the Anthropic Go SDK, released on 2026-10-14. The condition is a global tracer provider: when your app registers one, the upgraded SDK uses it to create spans, and those spans get exported together with your other traces. Requests the SDK sends also carry trace context headers, taken from the global propagator. If you don't want this, pass `option.WithoutOpenTelemetry()` to the client or set `ANTHROPIC_OPEN_TELEMETRY=false`.